Optimization Function Selection, a skill in the bio-research plugin of Anthropic's knowledge-work-plugins repository, gives six indicators that a research project is in good shape. They are a clear statement of the optimization function (the metrics by which the project is evaluated), a MEDIUM-HIGH score on at least one axis, a framework that matches the project type, alignment with key stakeholders, communication that signals the framework clearly, and benchmarking against comparable work.